One long function handles all of the search in Grace's real-estate listings assistant: embedding lookups, word matching and the final ordering. When a result looks wrong, her team cannot tell which part caused it, and no part can be tested by itself.

The modular design of the RAG (retrieval-augmented generation) pipeline in Claude Academy's course Building with the Claude API addresses this. Each search method is its own Python class: `VectorIndex` for semantic search and `BM25Index` for lexical search, both with `add_document()` and `search()`. A separate `Retriever` class forwards queries to them and merges the rankings with reciprocal rank fusion, which scores chunks by their ranks. That split keeps each search implementation focused and testable while giving a clean way to combine their strengths in the final system. Grace can break her function along those lines, test each index alone, and leave merging to the `Retriever`.